**Q: We're shipping our Zoom Meeting SDK integration inside Electron. I figure that means more checking than usual. Right?**

Right. The Zoom plugin in Anthropic's knowledge-work-plugins repository has a Meeting SDK Web Client View 5-Minute Preflight Runbook, and it states that wrapper platforms require extra runtime and bridge checks. The wrapper platforms it names are Web, React Native and Electron, so an Electron build is on that list, and the same advice would hold if your team moved to React Native. The note appears in the runbook's first step, which is about confirming the integration surface before any deeper debugging begins.